An airport wayfinding assistant reaches Claude Fable 5.2 through Claude in Microsoft Foundry. Travelers running for a gate need quick answers, so the developer copies a line from a colleague's Claude API project, `speed: "fast"`, and asks whether that is the right switch.

On Microsoft Foundry it isn't. The feature is fast mode, and Claude in Microsoft Foundry supports it for Claude Fable 5.2 deployments hosted on Anthropic. There fast mode has a model ID of its own and is not chosen by a request parameter.

The developer should send the assistant's requests to a `claude-fable-5-2-fast` deployment and leave `speed` out of the request entirely. The colleague's line remains correct for Messages API requests on the Claude API, where `speed: "fast"` turns fast mode on for Claude Fable 5.2.